A read loop that exits when a turn ends can exit on the wrong turn. On a self-hosted Claude Managed Agents server, this can happen if previous work is still running when you send a new message, leaving the new reply unread. Wait for the session to be idle first. Its status is visible in the console on your server, or, without leaving the terminal, through `ant beta:sessions connect <session_id>`.